**`managed-agent-cookbooks/`**

`managed-agent-cookbooks/` is the directory of Claude Managed Agent cookbooks in the anthropics/financial-services repository. It has one directory per named agent, identified by the agent's slug:

```
managed-agent-cookbooks/<slug>/
├── agent.yaml
├── subagents/*.yaml
├── steering-examples.json
└── README.md
```

The system prompt and skills in `agent.yaml` point to `../../plugins/agent-plugins/<slug>/...`. The files matching `subagents/*.yaml` define depth-1 leaf workers. `README.md` records the agent's security tier and handoff notes, and `steering-examples.json` completes the set.